**Tool result shape (MCP roadmap deliverable)**

"Tool result shape" is a deliverable in the Model Context Protocol (MCP) roadmap updated 2026-11-16. Under it, the Core Primitives Working Group, which is forming during this roadmap period, would redesign the `tools/call` interface. The redesign has two purposes: resolving fidelity disparities among return types, and streamlining the handling of structured and unstructured output. It belongs to the Improved Primitives priority area. Since the roadmap reflects current thinking, the redesign may be delivered differently than described or deferred.